Drivers for a food-truck collective check a status page only now and then, so its developer sees no reason to keep a connection open to the agent that assigns their parking spots. A fetch on page load would do.

Polling suits this. A plain GET on a Claude Managed Agents session's events path returns its events, and the listing is paginated, so a `page` query parameter fetches the next page:

```bash
HEADERS=(
  -H "Content-Type: application/json"
  -H "x-api-key: $ANTHROPIC_API_KEY"
  -H "anthropic-version: 2026-10-21"
  -H "anthropic-beta: managed-agents-2026-04-01"
)

curl https://api.anthropic.com/v1/sessions/$SESSION_ID/events \
  "${HEADERS[@]}"

curl "https://api.anthropic.com/v1/sessions/$SESSION_ID/events?page=page_abc123" \
  "${HEADERS[@]}"
```

The value `page_abc123` is a placeholder, and the second URL is quoted in the shell. Because of pagination, a status page that must show a long session's whole history has to request the later pages too. Both calls send the beta header `managed-agents-2026-04-01`.